**Our self-hosted Managed Agents server crashed mid-check, and now that risk detection check never finishes. I'll toggle the feature off and on to clear it. Good plan?**

Toggling won't help, because turning risk detection off and on leaves the stuck check in place. A check that was running when the server crashed blocks new checks until it clears by itself.

That happens 20 hours after the check started. Count from the start of the check, not from the time of the crash. In the meantime, the server log can show:

```text
waits for an open run
```

The fix is to wait for those 20 hours to pass.